Members of an RBAC Group in a Claude Enterprise organization fall back to other settings once their group's own installation setting for a Plugin is gone: either the Plugin's organization-wide setting or the settings held by their other groups. An administrator brings this about by passing the group's `rbac_group_` ID as the `target` of the Claude API's Remove Plugin Installation Setting endpoint, `DELETE /v1/organizations/plugins/{plugin_id}/installation_settings/{target}`, which applies to organization-owned Plugins.